**Will a minor SDK update move my PHP requests to a new API version?**

No. Staying within one major version of the Anthropic PHP SDK keeps requests on the Claude API version that was current when that major version came out. All Claude API requests run under some API version, and in this library the step to a newer one is an upgrade across major versions. The number to watch is therefore the SDK's major version.